Coding, bar-coding or de-identifying specimens, and redacting identifying information from transcripts of audio recordings, are example confidentiality protections for future studies that use stored trial material. A protocol should name such protections alongside the storage location (when it is not the clinical site), the storage period, and whether the site's IRB, or Institutional Review Board, will review future studies. These items are requested by Section 10.1.4, Future Use of Stored Specimens and Data, in the FDA/NIH protocol template of Anthropic's clinical-trial-protocol skill.